**Glossary: terms that come up when a Managed Agents session hits its spending cap**

These definitions apply to session budgets in Claude Managed Agents, a beta feature.

**List cost.** Everything a session consumes, priced by the platform at public list rates.

**Session budget.** A hard ceiling on one session's list cost. It is a US-dollar amount written in cents, so `"500"` means $5, and the platform enforces it by no longer issuing model requests once the cap is reached.

**Task budget.** A separate feature of the Messages API with a similar name. Its unit is tokens, and it is advisory: the model uses it to regulate itself within one agentic loop.

**Shared cap.** The way a budget works in a multiagent session, which runs several threads. All threads spend from the session's single budget, and no setting caps an individual thread.

**`budget_reached`.** The stop reason reported for work that the cap has paused. Each thread pauses independently, so one thread can show `budget_reached` while a sibling is still completing its in-flight request.

**Settle event.** An event that closes out work already in progress: `user.tool_confirmation`, `user.tool_result`, `user.custom_tool_result` or `user.interrupt`. A session at or over its budget accepts only these.

**Work-starting event.** An event such as `user.message` that would begin new work. At or over the budget it is refused with a 400 error, and the error text names the settle events that remain acceptable.

**`requires_action`.** The state of a thread that is waiting for the client to answer a request. It takes precedence over the cap in session-level reporting: with one thread at `requires_action` and another at `budget_reached`, the session reports `requires_action`. The request still needs its answer, and the budget lets that answer through because it is a settle event.